# Design note: what a deployment update means for future sessions in Claude Managed Agents

Three parameters of the Claude API's beta Update Deployment endpoint (`POST /v1/deployments/{deployment_id}`) govern how later work runs: the spend ceiling, the async tools setting and the agent version.

## Spend ceiling

`budget` caps spending for future sessions. In the deployment object it looks like this:

```json
{
  "type": "limit",
  "max_list_cost": {"amount": "2500", "currency": "USD"}
}
```

The amount is a string counted in cents, which makes "2500" a $25 limit and "500" a $5 limit. An update replaces the budget wholesale. Sending null removes it, leaving sessions created from then on uncapped.

A cap depends on pricing being known. If the deployment agent's model has no public list price, the update is rejected. For a multiagent roster, validation is repeated in full whenever a fire copies the cap, and it fails closed in the same manner.

## Async tools

`async_tools` determines whether the agent in future sessions can continue working and respond to messages while tool calls run. A change takes effect from the next run. Choosing `enabled` produces a 400 error if a model available to the agent does not support async tools. The field cannot be null; a deployment with the feature off reports `{"type": "disabled"}`.

## Agent version

`agent` accepts two forms. A bare agent ID string moves the deployment to the agent's latest version, while an `agent` object naming both id and version selects that exact version. Omitting the parameter keeps the present agent, and clearing it is not allowed. An update that only adjusts the budget or async tools should therefore leave `agent` out unless re-pinning is wanted.